A drone-photography service keeps its flight planner in one GitHub repository and a shared map library in another. So that an agent could read both, a developer wrote a nightly job that copies the two into a throwaway combined repository, and the copy is always a day stale.

The job is unnecessary. With GitHub access in Claude Managed Agents (beta), one session can mount several repositories. Each `github_repository` entry in the `resources` array, spelled `Resources` in C# and Go, mounts another repository in the session sandbox. In Python, where `client` is the SDK client and `agent` and `environment` already exist:

```python
session = client.beta.sessions.create(
    agent=agent.id,
    environment_id=environment.id,
    resources=[
        {
            "type": "github_repository",
            "url": "https://github.com/org/planner",
            "authorization_token": "ghp_your_github_token",
        },
        {
            "type": "github_repository",
            "url": "https://github.com/org/maps",
            "authorization_token": "ghp_your_github_token",
        },
    ],
)
```

With `mount_path` omitted, each clone lands in `/workspace/<repo-name>`. Repositories stay attached for the session's lifetime, so she lists both at creation.